**Runbook: preflight checks for four `/claude-api` subcommands**

The `claude-api` skill is an Agent Skill that gives Claude up-to-date Claude API reference material. Typing `/claude-api` in any environment where it is installed invokes it manually, and whatever follows the command is optional: nothing, a subcommand, or ordinary prose. This runbook lists four Messages API subcommands and what to confirm before each.

**1. Changing the model**

```text
/claude-api migrate
```

Use it when moving code to a newer Claude model. It gives step-by-step guidance that includes breaking changes and shifts in behavior.

**2. Repairing conversation history handling**

```text
/claude-api preserved-thinking-migration
```

Use it when the application edits conversation history that contains `thinking` blocks. Some history edits invalidate those blocks, and this subcommand finds such edits, measures them, and fixes them.

**3. Attributing traffic to end customers**

```text
/claude-api user-profiles
```

End customers are the people or organizations who use Claude through your product. The subcommand changes your code so that it creates user profiles for them and attributes requests to them. Preflight: update Claude Code, because this subcommand comes with the skill bundled in its latest version.

**4. Checking eligibility for zero data retention (ZDR)**

```text
/claude-api customer-zdr-eligibility
```

The output is code that determines which end customers are eligible for ZDR. Preflight has four items, and all must pass:

- Claude Code is on the latest version.
- Telemetry is not turned off.
- Claude Code is not running through a cloud platform.
- Claude Code is not running through a Claude apps gateway.